A brand lead at a software company has two requests for the admin of her Claude Enterprise organization. She wants only her small brand team to be able to set up and alter the company's design system, and she wants the social media team to make brief animated clips that they can save as video files.

Each request maps to its own custom role capability. Design systems grants the ability to create and edit design systems, so the admin turns it on in the brand team's role and leaves it off elsewhere. Motion grants the ability to make short motion pieces that play in place and export as video, so it goes into the social team's role. Both toggles are on the role's Capabilities tab, reached through Organization settings > Roles.